Midway through a long database migration task, a data engineer notices that Claude Code no longer works the way it did an hour ago. The session shows `auto mode disabled by settings`, although she changed nothing herself.

Her administrator has turned off auto mode, the permission mode in which a classifier model reviews actions so that Claude can run without routine prompts. Administrators do this by setting `disableAutoMode` to `"disable"` in managed settings. When that setting reaches a running session from an admin-deployed source, the session leaves auto mode and displays the message she saw.

The behavior depends on the version. Before Claude Code v2.1.251, a session that was already in auto mode kept it until the session ended. An administrator whose developers run those earlier versions should expect open sessions to continue in auto mode until they close.